Priya is building a personal-assistant app on Claude through Google Cloud's Vertex AI. A user types, "Remind me on January 1 that taxes are due and that I have a doctor's appointment." The two reminders have nothing to do with each other, so she wonders whether Claude can request both in one reply.

It can. With tool calling, Claude asks the application to run a function by placing a tool use block in its assistant message, and one message may hold several blocks. That lets Claude run tools in parallel without a separate request for each. Priya's ideal reply is a single message with two `set_reminder` tool uses, "Taxes due" and "Doctors appointment". The Claude Academy course "Claude with Google Cloud's Vertex AI" cautions, however, that getting this behavior consistently can be challenging in practice, and it offers the batch tool pattern as a workaround.